# Glossary: five terms for vaulted API keys in Claude Managed Agents

**`environment_variable` credential.** A vault entry that lets code in an agent's sandbox use an API key without holding it. It requires Anthropic-managed egress and is not supported with self-hosted sandboxes. The label `display_name` is a top-level field, and the rest belongs to `auth`:

```json
{
  "display_name": "Notion API key for sandbox",
  "auth": {
    "type": "environment_variable",
    "secret_name": "NOTION_API_KEY",
    "secret_value": "ntn_your-secret-here",
    "networking": {
      "type": "limited",
      "allowed_hosts": ["api.notion.com"]
    },
    "injection_location": { "header": true, "body": false }
  }
}
```

`secret_name` is the name that keys the credential, and `secret_value` holds the real key.

**Placeholder.** The opaque string that the sandbox sees instead of `secret_value`. The real value takes its place at egress, after the request has left the sandbox.

**`networking`.** The credential's host policy, which has two types. `{"type": "limited", "allowed_hosts": [...]}` is strongly recommended, since it keeps the key from ever going to an unauthorized host. `{"type": "unrestricted"}` serves cases where nobody can list the domains ahead of time.

**`injection_location`.** An optional sibling of `networking` with the shape `{header: bool, body: bool}`. It selects the parts of an outbound request that receive the secret. It works independently of `allowed_hosts`, which selects the hosts that a substituted request can target. A credential has one `injection_location`, and that setting applies across all of its allowed hosts.

**Disabled location.** A part of the request whose flag is `false`, such as the body in the JSON above. A placeholder found there is left alone: it is not replaced with the key and it is not removed. The third-party service receives the literal opaque string in that position.